**When the job outlasts the workday**

At half past five, Amara has to leave for her daughter's recital, and the refactor she started with Claude on her computer is nowhere near finished. She considers leaving the laptop open on her desk overnight.

Cloud sessions in Claude Code Desktop, the Code tab of the Claude desktop app, make that unnecessary, because they continue even if she closes the app. There are two ways to use them. For a task she knows will be long, she can send the work to the cloud from the start; **Cloud** is one of the choices in the environment selector when starting a session. For tonight's refactor, which took longer than expected, she can move the session she already started to the cloud. The Code tab needs a Pro, Max, Ultra, Team, or Enterprise subscription.